**Q: Matching on the whole Bash tool is too broad for my Claude Code hook. Can I target only certain commands? And how do I match MCP tools?**

Both are possible through the matcher, the string that filters which tools trigger a hook. An argument pattern such as `"Bash(npm test*)"` matches specific command arguments rather than every Bash call. This PermissionRequest hook, which fires before a permission dialog would appear, applies to Bash commands starting with `npm test`:

```json
{
  "hooks": {
    "PermissionRequest": [
      {
        "matcher": "Bash(npm test*)",
        "hooks": [
          {
            "type": "command",
            "command": "/path/to/validate-test-command.sh"
          }
        ]
      }
    ]
  }
}
```

For Model Context Protocol (MCP) tools, Claude Code matchers use patterns in the format `"mcp__memory__.*"`.